A data problem, rather than a model fabricating an answer, was usually the real cause when someone believed they had caught a hallucination in Rocket Money's financial agent. That observation came from Chase Adams, the company's VP of AI Engineering, who also said the team had not had any meaningful hallucination patterns. He was describing Rowan, the text-message agent Rocket Money built on Claude.